What remains adjustable once a session is under way in the Claude Managed Agents beta falls into two groups. One group is the session's `title`, `metadata` and `budget`, which are changed through session-update paths of their own. The other group comes from the agent configuration and is small: the list of tools and the list of MCP servers. Those two fields, `tools` and `mcp_servers`, are the only agent-configuration fields open to change, and `sessions.update()` changes them while the session is `idle`.